**The Terraform agent resource holds the model that lasts**

The agent's resource in the Terraform provider determines which model a Terraform-managed Claude Managed Agents (beta) agent ends up with. When migrating such an agent, write the `model` object, meaning the new model's ID plus each setting you chose, into that resource. A model change sent any other way, such as a direct API update, survives only until the next `terraform apply`, which changes the model back.